**Making a custom tool available while Claude reads an image**

Extraction from an image through a tool takes one Claude API request that includes both the picture and the tool definition. In the Claude Cookbook's Python nutrition-label example, the picture and prompt are in `message_list`, and the definition of `print_nutrition_info` is in the dictionary `nutrition_tool`. The call targets `claude-opus-5-5` with a limit of 4096 tokens:

```python
response = client.messages.create(
    model="claude-opus-5-5",
    max_tokens=4096,
    messages=message_list,
    tools=[nutrition_tool],
)
```

Note that the tool is wrapped in a list even though there is only one. The argument that carries it is `tools`, on the method `client.messages.create`.